Async tools on the Messages API (Claude Opus 4.8 and newer models) typically produce a conversation of five messages:

1. The user's task.
2. Claude's `tool_use` block for the slow tool.
3. A `user` message with a `tool_result` that has `status: "running"`.
4. Claude's text, followed by a call to `wait`.
5. A `user` message with the result for `wait` and the final result of the slow tool.

The request that the application sends right after the slow call uses the same `tools` as the later request and contains only messages 1 to 3.